The full secret of a Compliance Access Key or Admin API key is shown only once, so a bad stored copy can only be replaced by creating a new key. Before doing that, check whether the fault lies elsewhere by comparing what the client transmits with the secret that was saved at creation. A value that was cut short or changed no longer matches a usable key, and the Claude Compliance API rejects it with status 401, type `authentication_error`, and this text:

```text
API key is invalid.
```